**The rejected single-mode design for MCP Events**

The single-mode-plus-proxies design was an alternative considered for the Model Context Protocol (MCP) Events extension. It would have defined one delivery mode and let proxies synthesize the other two. SEP-3415 (created 2026-10-05, Final) rejected it and kept poll, push and webhook. The objection was that every deployment not fitting the chosen mode, which is most of them, would need an always-on, trusted intermediary holding cursors (resume positions) and webhook secrets. The proposal leaves room to revisit this if real deployments converge on a subset of modes.